**Q: So the law-student flashcards skill in anthropics/claude-for-legal is a full spaced-repetition system and I can drop Anki?**

No, it doesn't claim to be one. The skill describes itself as "Not a full SRS system", where SRS stands for spaced-repetition system. What it offers is simple Leitner-style buckets, in which each card sits in a group that reflects how well you have been recalling it. Its own assessment of that design is "Good enough to study, light enough to maintain."

On Anki the skill is direct: "If you want Anki, use Anki". It positions itself for the moments when you are already in chat and want a quick drill.